The Java, Rust and PHP SDKs each expose the Spend Limits API, which manages per-member spend limits for Claude Enterprise organizations, through a beta accessor:

```
Java: client.beta().organization().spendLimits()
Rust: client.beta().organization().spend_limits()
PHP:  $client->beta->organization->spendLimits
```

Java and Rust chain method calls and differ only in the final name, camelCase for Java and snake_case for Rust. PHP uses the arrow operator with no parentheses.